The competitive-brief skill, from the product-management plugin in anthropics/knowledge-work-plugins, organizes its work into four numbered steps. Step 1 is Scope the Analysis, step 2 is Research, step 3 is Generate the Brief, and step 4 is Follow Up. Claude first questions the user, then gathers information, then writes the competitive analysis brief, and finally offers further deliverables.